Tagging a Python request with the right end customer needs no manual header code. A platform with Enterprise Frontier Safeguards (EFS, in beta) on Claude Models on Google Cloud (Google managed) passes the customer's profile ID as `user_profile_id`, and the SDK sets `anthropic-user-profile-id` from it. The endpoint's region has to be one with a saved bucket. With the SDK's Google Cloud support installed, the client class is `AnthropicVertex`:

```python
from anthropic import AnthropicVertex

profile_id = "uprof_011CZkZCu8hGbp5mYRQgUmz9"
client = AnthropicVertex(project_id="my-project", region="us")

message = client.messages.create(
    model="claude-fable-5-2",
    max_tokens=256,
    messages=[{"role": "user", "content": "Summarize this ticket."}],
    user_profile_id=profile_id,
)
```